An engineering manager hears that one solar company's web automation tests showed a near-perfect score, and he asks what the number was, what it was measured against and what went wrong in the miss. The figure comes from Freedom Forever's own internal benchmark, which ran agent frameworks five times each on eight mock permit websites. Claude Agent SDK passed 39 of 40 runs, or 97.5%. Rob Richardson, Freedom Forever's VP of Product, put it this way: "Claude Agent SDK scored 97.5% on our benchmark—we couldn't break it." He explained the one miss: "The single failure was a rate limit issue from running dozens of parallel agents, not the agent itself. Other frameworks hit 20–60% at higher cost." The manager should read these as Freedom Forever's results on its own test sites, reported in Anthropic's case study.